**Will the create call for a dream block until the cleanup is done? I'm sizing a request timeout.**

It won't wait for the cleanup. Dreams in Claude Managed Agents (research preview) are asynchronous jobs that reorganize a memory store, and creating one returns the job record in a queued state. These fields are excerpted from the response:

```json
{
  "type": "dream",
  "id": "drm_01AbCDefGhIjKlMnOpQrStUv",
  "status": "pending",
  "outputs": [],
  "session_id": null,
  "ended_at": null,
  "archived_at": null,
  "error": null
}
```

The empty `outputs` array and the four null fields are normal at this stage, since no finished store exists yet. Save the `drm_` ID and poll it, in Python with `client.beta.dreams.retrieve(dream.id)`. A dream typically takes minutes to a few hours, driven by the number of input transcripts.